`google-ads` and `microsoft-ads` are two platform-specific skills in the Windsor.ai for Search Ads plugin for Claude. The first analyzes and manages Google Ads through Windsor.ai, for example by pulling campaign, ad group or keyword metrics such as cost, impressions and clicks. The second analyzes and manages Microsoft Advertising (Bing Ads) through Windsor.ai, pulling live campaign, ad group, keyword or ad metrics.